The brief-section-drafter skill, part of the litigation-legal plugin in Anthropic's claude-for-legal GitHub repository, instructs Claude to be candid about weak arguments. When authority cuts the other way, the facts don't support a point, or an inference is a stretch, Claude is told to flag the point instead of presenting a shaky argument as solid. The skill supplies the wording of the flag:

> "This point is weak — [authority] cuts the other way. Consider whether to press it (here's how you'd frame it), concede and pivot to [stronger point], or drop it. `[review — strategic call]`."